**Typing a URL or code in the middle of a spoken conversation with Claude**

Some input, like a URL or a piece of code, calls for a keyboard even when the rest of a conversation with Claude is spoken. The reverse also happens: a user types the first messages and then wants to carry on hands-free. Neither case requires a new chat, because the earlier context carries over in both directions. Claude allows this by letting one conversation move back and forth between text and voice mode.